**A rollback plan with one impossible line**

"If anything breaks, switch the old permission back on." That line closes the migration plan for a garden-design assistant whose landscaping clients pay for Claude usage through their own Claude organization.

The line can't be carried out. The assistant's OAuth app uses Linked billing, a beta feature of Claude Platform, and it was created early enough to have the deprecated scope `org:billing_attribution`. Once someone removes that scope on the app's **Permissions** tab in the Claude Console, it can't be added back. The plan should treat removal as a one-way step with no rollback. The steps for giving clients their own tokens don't include removing it: turn on `billing:attribution` under **Billing** and **Offline access**, confirm that the app has a default workspace, and have each client approve again with `billing:attribution offline_access`.